**The three parts of a good MCP tool description**

An MCP tool description is the text Claude reads to decide which tool, if any, can help with a request. A good one covers three points. It says what the tool does, such as finding available rooms. It says when to use the tool, including the cases where Claude should pick another tool or none at all. And it says what the tool can't do, meaning the limits Claude can't see for itself, such as information the tool doesn't return.